**Q: Regulatory-legal `/gaps`: where does the data come from?**

It comes from a YAML file called the gap tracker. The `/gaps` skill in the Regulatory Counsel plugin (regulatory-legal, in Anthropic's claude-for-legal repository) tracks gaps that have been flagged and not yet closed, and the first step of its instructions tells Claude to read this file:

```
~/.claude/plugins/config/claude-for-legal/regulatory-legal/gap-tracker.yaml
```

Reading `gap-tracker.yaml` is step 1, ahead of the steps for closing a gap, risk-accepting a gap or reporting the open ones. The detailed schema for the tracker is kept in a separate reference skill named gap-surfacer.